**Slightly over the ceiling is not over**

A Claude API setup whose measured cost per task exceeds the agreed limit by less than the noise keeps its place: provided it was not dropped as a clear loser after the quick first pass, it receives the full eval. The excess has to be larger than the noise before cost shuts a setup out of a full pass. When it is, the latency sweep over model, effort and thinking labels that setup "above your cost limit".